**Keeping notifications quiet while a user answers a mod's dialog**

A Claude Code mod may open a pane that asks a question, and toasts popping up would interrupt the user's decision. In the terminal, Claude Code can delay them for as long as that pane is the one on display, then let them through. The delay is broad: it affects toasts from `$.ui.toast`, toasts from every other mod, and the short-lived notifications of Claude Code itself. A long-lived pane would hide all of these from the user, so only answer-and-leave dialogs should pass `holdToasts: true` to `$.ui.open`.

```javascript
await $.ui.open({ id: 'confirm', focus: true, closeOnEscape: true, holdToasts: true })
```